Marcus, a solo game developer, adds a Runway plugin to Claude and hopes to get a cutscene back by asking for one in conversation. He has not signed up for anything with Runway yet. He wants to know what is missing.

The Runway Dev listing in the Claude marketplace states its limitations: "the plugin provides integration guidance and account-management tools. Media generation runs through the Runway API in your application. You need a Runway Dev account to access project resources."

Two steps follow for Marcus. First, he needs a Runway Dev account, since project resources are inaccessible without one. Second, the cutscene has to come from his own code calling the Runway API. The Runway Dev plugin supports that work: its skills give guidance on the official SDKs, and its account tools let a coding agent inspect the models his project can use, with their input limits and prices.